The Zoom plugin for Claude, in its troubleshooting notes for the Electron Meeting SDK, reports that the SDK package README contradicts itself about Electron versions. The README mentions installing Electron `33.0.0`. That same README also says the sample app currently does not support Electron 10 or above. The notes file this under the heading "Electron version guidance contradiction" on their "Deprecated and Contradictions" page.